**How to Evaluate a Security Agent the Way eSentire Does**

eSentire, a managed detection and response provider, runs an investigation agent on Claude Opus 4.6 within its Atlas platform. It measures the agent's rigor through continuous production evaluation and also reports outcome figures. These steps restate the approach described in the eSentire case study on claude.com.

1. **Sample production cases.** Draw a sample from the cases that the agent has investigated.
2. **Have senior experts review independently.** Senior security operations center experts examine those same cases on their own.
3. **Measure alignment on several dimensions.** eSentire's dimensions include whether compromise occurred, the severity classification, and the recommended response.
4. **Report agreement on the final verdict.** Over more than 500 adjudicated outcomes, the agent consistently achieved above 90% alignment with the senior experts.
5. **Compare with junior analysts.** Under the same methodology, the agent outperformed eSentire's junior analysts.
6. **Track how far attackers got.** Across nearly two million protected endpoints, lateral movement to a second device occurred in fewer than 0.5% of incidents, and ransomware encrypted files in less than 0.04%. All of those cases were detected.
7. **Set results against an industry figure.** eSentire contained 99.96% of ransomware before any file encryption, more than twice the industry average of 44% stopped at that stage.

Steps 1 through 5 concern the quality of the agent's verdicts relative to human analysts. Steps 6 and 7 concern what happened in customer environments over 12 months of production.